`headersHelper` and `headersHelperArgs`, which name a header-printing script and its arguments in a Claude Desktop on 3P `managedMcpServers` entry, are marked as requiring consent. A value that a bootstrap server (a server that returns configuration to the app) delivers applies only after the user approves it, unless machine-scoped device management set that server's address. The `trustBootstrapDelivery` key overrides this default. No approval is needed for a value set in an MDM profile, the local configuration file or the Enterprise Admin Console.